**Running async call and the `messages` array**

A running async call is a tool call on the Claude Messages API that was answered with `status: "running"` and hasn't had a final result yet. For as long as it is in that state, `messages` must include the call and every result sent for it, from the first running result through each progress update. The API reads a call's state only from the conversation and doesn't report which calls are running.